Six things can be searched when Claude does research for a German GmbH or UG: the Handelsregister (commercial register), tax offices, notaries, banks, countries and domains. A tool named `check_domain_availability` appears among those on offer. This search ability is listed under Recherche for Legistry, a connector in the Claude marketplace that requires a Legistry account with at least one company.